An alert fires in a civil-engineering consultancy's chat channel: "bridge_calcs file removed from project." The engineer who owns it replies that the file is right there and that she saved it ten minutes ago. The monitoring script had treated a 404 on a stored file ID as a removal.

Her project belongs to Claude's new projects experience (`is_coordinated` is `true`). In such a project, each save assigns the file a new ID, and the Compliance API returns 404 for the old one. The 404 does not show that the file is gone.

Before alerting, the script should call List project attachments again to get the current ID:

```bash
curl --fail-with-body -sS -G \
  "https://api.anthropic.com/v1/compliance/apps/projects/$PROJECT_ID/attachments" \
  -H "x-api-key: $ANTHROPIC_COMPLIANCE_ACCESS_KEY" \
  -H "anthropic-version: 2026-10-21"
```

The endpoint is for Claude Enterprise organizations and uses a Compliance Access Key with `read:compliance_user_data`.